**Animating a grid without rerunning the render hook**

A Claude Code mod that shows a changing heat map or game board in the terminal can update the picture without another pass through its `ui.render` hook. It sends fresh cells to the `Raster` element on display, keeping the size unchanged, and identifies the target by the pane's `id` (passed as `requestId`) plus the element's `key`. The method for this single-element repaint is `$.ui.blit`.

```javascript
// Pane id 'heat', Raster key 'grid'; nextCells is the new base64 cell string
$.ui.blit({ requestId: 'heat', key: 'grid', columns: 3, rows: 2, cells: nextCells })
```